A developer at a freight brokerage maintains an agent built on Claude Managed Agents. One of the tools it calls, served by an MCP server, takes hours to reconcile shipping records. She wants to know whether Anthropic has released anything for calls that long, and how mature it is.

The feature she is looking for is MCP Tasks. Anthropic announced on December 9, 2026 that MCP Tasks is available in beta on Claude Managed Agents. An MCP Task is a background job: an MCP server runs a long call as a task for up to 24 hours while the agent keeps working.

On maturity, the announcement labels the release a beta. It covers eligible models on the Claude API, Claude Platform on AWS, and Claude Models on Google Cloud (Anthropic managed). Her MCP server would need to support the MCP Tasks extension and protocol version 2026-07-28.